The scheduled repository reviewer from the Claude Cookbook (Claude Agent SDK, Python) belongs on a persistent host. Resuming a review depends on two local files surviving between cycles. One is `.last_review_session`, the session file in the script's service directory. The other is the session transcript that the SDK writes under `~/.claude/projects/`, or under the `projects/` directory in `CLAUDE_CONFIG_DIR` when that variable is set. Give the job a user whose file access is limited to what the review needs, and perform every setup step as that user.